Ten tools make up one virtual card plugin in the Claude marketplace. Four have names about retrieving or listing: `get_card`, `get_pan`, `list_cards` and `list_transactions`. Another four have names about creating, pausing, unpausing or closing a card: `create_card`, `pause_card`, `unpause_card` and `close_card`. The last two are named as updates: `update_card_memo` and `update_card_spend_limit`. This set of tools belongs to the Privacy.com plugin for Claude.